Knowing what Anthropic keeps from Foundry calls in one Azure subscription doesn't tell you what it keeps in another, because Anthropic configures this subscription by subscription for Claude in Microsoft Foundry. A developer who runs staging and production in separate subscriptions therefore has two configurations to ask about. The configuration is called the subscription's retention settings, and questions about it go to your Microsoft seller or to your Anthropic account team.